With one afternoon to compare vendors, the developer of a meeting-minutes app wants to run her existing test transcripts through Claude. All of her code talks to OpenAI's chat interface, and rewriting it for a trial is not worth the time.

Anthropic launched an OpenAI-compatible API endpoint on February 27, 2025 for this kind of test. In an existing OpenAI integration, three values changed:

1. the API key,
2. the base URL,
3. the model name, set to a Claude model.

Nothing else had to change to try Claude models. The compatibility layer supported core chat completions functionality, so any part of her app that goes beyond core chat completions needs a check against the OpenAI SDK compatibility page before she relies on the trial's results. The endpoint was introduced as a way to test Claude models.